To look something up in an organization's internal documentation from Claude Code, a user can turn to a dedicated skill in the Atlassian MCP plugin. That plugin, found in the Claude marketplace, works with Atlassian Cloud products including Jira, Confluence and Compass. The skill for querying internal documentation is:

```
/search-company-knowledge
```